A video game studio translates item descriptions in bulk with Claude. The producer keeps asking how far along the job is and how many lines failed, and the developer's internal dashboard shows only a spinner.

The numbers are already on the batch object. In Claude's Message Batches API, which handles Messages API requests asynchronously, a batch has a `request_counts` field with counts such as `processing`, `succeeded` and `errored`. With the TypeScript SDK, where `messageBatch` is the batch the studio created:

```typescript
const batch = await client.messages.batches.retrieve(messageBatch.id);
console.log(`Processing: ${batch.request_counts.processing}`);
console.log(`Succeeded: ${batch.request_counts.succeeded}`);
console.log(`Errored: ${batch.request_counts.errored}`);
```

During polling, the dashboard can display `processing` next to `processing_status`. Once `processing_status` is `"ended"`, the `succeeded` and `errored` counts give the producer a summary of the outcome.